**Briefing: the AlloyDB Omni plugin in the Claude marketplace**

AlloyDB Omni is a plugin listed in the Claude plugin marketplace, the part of claude.com where plugins are presented and offered for installation. Its page is at claude.com/marketplace/plugins/alloydb-omni.

The listing describes the plugin in one sentence: "Create, connect, and interact with an AlloyDB Omni database and data." That sentence names three actions. The first is creating an AlloyDB Omni database, the second is connecting to one, and the third is interacting with the database and the data that it holds.

The name has two meanings on this page. AlloyDB Omni is the title of the plugin, and it is also the database that the plugin works with. Someone who installs the marketplace item is installing the plugin, while the things being created, connected to and interacted with are the database and its data.

Beside the description, the listing carries the label "Anthropic verified". It also shows an install count, which stood at 244 when the page was recorded.